**Post-mortem: a rejected proposal in round four**

*Background.* A team was hill-climbing a Claude-powered recipe assistant, changing its system prompt and rerunning a fixed eval each round. An analyzer subagent proposes each change from the train split; the test split is held out. The round-four proposal was discarded for four reasons.

*1. Focus cases came from an unfiltered file.* Someone scanned `trajectory/scores.tsv`, which shows how each case has moved across rounds, and picked cases that included test rows. Letting test-row movement shape a proposal leaks the held-out signal. The file must be filtered to train rows first, and the proposal must not reference test cases.

*2. The diff named dishes.* It added "risotto" and "sourdough," lifted from failing train cases. That is memorization: it helps train and does nothing held-out. The change should have described the failure behavior, which was dropping quantities when scaling servings.

*3. A deletion listed only its benefits.* The proposal removed a paragraph about substitutions and named the cases expected to recover. Transcripts show what a block makes the model do, but not what it prevents or enables without visible action. A removal has to name the cases expected to regress too.

*4. Evidence was paraphrased.* Every cited trace needs its relevant lines quoted verbatim, followed by its path in this form:

```
<vN>/traces/<case_id>_rep<k>.json
```

The team's `report.html` was built by the full viewer, so each citation also needed the link that opens that exact rep in one click:

```
report.html#tab=transcript&ex=<case_id>&cmp=<vN>&rrep=<k>
```

Had the full viewer not built the report, the link would have been left off.